**Can I bring up the iOS Simulator pane in Claude Code Desktop by hand, without waiting for Claude to launch my app?**

You can. Select **iOS Simulator** in the session's title bar or in its side panel. One condition applies: manual opening is possible once the session has a simulator attached or once Claude Code detects iOS app work. The pane, which is in public beta in Claude Code Desktop on macOS, shows your app running in Apple's iOS Simulator next to the conversation. Opening it yourself is optional, since Claude opens it automatically when it runs your app in a simulator.